`content_block_start` and `content_block_stop` bracket every content block in a Claude Messages API stream. Any number of `content_block_delta` events, which are incremental updates, can fall between them. The block's `index` gives its position in the final Message's `content` array. Three kinds of block arrive whole, with no deltas:

- `redacted_thinking` blocks, unless token estimates are requested
- server tool results, such as `web_search_tool_result`
- the `fallback` block of a server-side fallback